**Q: There's a component I love and want to imitate, but I can't explain it in detail. A screenshot is the best thing to show Claude Fable 5, isn't it?**

Source code is better, according to the author of "A field guide to Claude Fable 5" (claude.com, July 6, 2026). When you can't describe something in detail, the author recommends giving Claude a reference. Diagrams, documentation or pictures work, but the author calls source code "the absolute best reference." Point Fable at the folder of the library or design component and say what to look for, even if it's in a different programming language. That gives much richer detail on markup and structure than a screenshot. One example prompt has Claude read a Rust crate in `vendor/rate-limiter` and reimplement its backoff semantics in a TypeScript API client.